**Zoom Agentic Search: what it is and how it answers**

Zoom Agentic Search is an AI enterprise search product powered by Claude. It is listed on the Claude Marketplace, where its tagline reads: "Grounded answers from your conversations and enterprise knowledge, right within Claude." The tagline names both the material the product draws on, which is a user's conversations and enterprise knowledge, and the place the answers appear, which is Claude itself.

The component behind these answers is what the listing calls Zoom's unified context layer. According to the listing, Zoom Agentic Search for Claude uses this layer to give responses that are grounded and permission-aware.

The listing explains the product by contrast with two other ways of working: analyzing raw transcripts, and chaining together multiple tools. In place of either, it says, a user can put a question directly to Claude and receive a synthesized response. Four kinds of material serve as context for that response:

1. the user's latest meeting summaries
2. work conversations
3. documents
4. connected data sources

One use that the listing singles out goes under the heading "Surface what's buried." The claim is that Zoom Agentic Search can find decisions, action items and other work context that sit deep in meetings, chats and documents.